Between the moment Google Cloud's Vertex AI accepts a request and the moment it returns text, Claude breaks the input into pieces, turns each piece into numbers, refines the numbers using the surrounding words, and then chooses output words. In order, these four stages are named Tokenization, Embedding, Contextualization, and Generation. They take place during Model Processing, the third of the five steps in the request flow.